**Q: Use case guides vs. Claude Cookbook: redundant?**

No, they are different kinds of material. The Claude use case guides are in-depth production guides for building common use cases with Claude, and their overview is at https://platform.claude.com/docs/en/about-claude/use-case-guides/overview. The Claude Cookbook, at https://platform.claude.com/cookbook, is a collection of replicable code samples and implementations. Choose by what you are missing. If you need a thorough treatment of how to build a common use case for production, read a use case guide. If you need code that you can reproduce, go to the Cookbook. A project can draw on both: a guide for the depth and the Cookbook for the sample code.